An operations engineer at a logistics company spends part of every week keeping her team's Claude add-ons in order. She already has internal scripts and an automated release process, and she wants those to handle the add-ons too.

Anthropic announced that the Plugins API is now generally available, and it addresses this need. The API lets Claude Enterprise admins manage their organization's plugins from their own tools and release pipelines, meaning the automated steps a team uses to ship new versions. Her scripts could then list plugins, publish versions and control access.

One condition applies: the Plugins API is available to eligible Claude Enterprise organizations. Before building anything, she should confirm that her company's organization is one of them. Setup then begins with the primary owner creating an Enterprise Admin API key.